`anthropic.BetaEnvironmentNewParams` is the Anthropic Go SDK struct that describes a new Claude Managed Agents environment. It carries a `Name` and a `Config` union, whose `OfCloud` variant takes `*anthropic.BetaCloudConfigParams` for a cloud environment. Passing the struct to `client.Beta.Environments.New` yields the environment and an error, and the environment's `ID` has the form `env_...`.

```go
environment, err := client.Beta.Environments.New(ctx, anthropic.BetaEnvironmentNewParams{
    Name: "my-dev-env",
    Config: anthropic.BetaEnvironmentNewParamsConfigUnion{
        OfCloud: &anthropic.BetaCloudConfigParams{
            Networking: anthropic.BetaCloudConfigParamsNetworkingUnion{
                OfLimited: &anthropic.BetaLimitedNetworkParams{
                    AllowPackageManagers: anthropic.Bool(true),
                    AllowMCPServers:      anthropic.Bool(true),
                },
            },
        },
    },
})
if err != nil {
    panic(err)
}
fmt.Println(environment.ID) // env_...
```